**Removing an engineer's home network from our Claude Enterprise allowlist didn't end his GitHub-triggered Claude runs. What did I miss?**

The IP allowlist, a beta feature, blocks his access from unlisted addresses, but it leaves his cloud scheduled tasks alone. They go on starting runs on schedule or on GitHub events, with no time limit.

Two actions stop new runs for a single user:

- Remove him from the organization.
- Take away any custom roles that give him the scheduled tasks permission.

With the second option, check every custom role he holds, since any role that grants the scheduled tasks permission needs to go.